On election night, traffic spikes at a local radio station's headline-rewriting tool, and editors see only "something went wrong." The developer wants the log to say whether the station sent too many requests or the server had trouble.

Failed Claude Messages API requests carry an HTTP 4xx or 5xx status code and return error details about the processing failure. The Anthropic Python SDK raises `anthropic.APIStatusError` for them, and `status_code` tells them apart: 429 means the rate limit was exceeded, and 500 means a server error.

```python
client = anthropic.Anthropic()

try:
    response = client.messages.create(
        model="claude-opus-5-6",
        max_tokens=1024,
        messages=[{"role": "user", "content": "Shorten this headline: ..."}],
    )
except anthropic.APIStatusError as e:
    match e.status_code:
        case 429:
            print("Rate limit exceeded")
        case 500:
            print("Server error")
```

Successful requests don't reach this handler. They return a message whose `stop_reason` field says why generation ended, and that field needs its own check.